**Worked example: pricing a single Claude Sonnet 5 call**

Claude models are billed by the token, a piece of the text that a model processes. Input tokens and output tokens carry separate rates, and each rate is quoted per million tokens. Pricing one call takes two things: the token counts and the model's two rates.

The counts come from the response. Every Messages API response includes a `usage` block with the exact token counts that were billed. Here is an illustrative block from a Claude Sonnet 5 call:

```json
"usage": {
  "input_tokens": 780,
  "output_tokens": 41
}
```

The rates below are the ones listed in August 2026. They are dated figures, so look up the rates that apply today on Claude's pricing page before pricing real work.

| Model | Input, per million tokens | Output, per million tokens |
|---|---|---|
| Claude Haiku 4.5 | $1 | $5 |
| Claude Sonnet 5 | $2 | $10 |
| Claude Opus 5 | $5 | $25 |

Multiply each count by its own rate and add the two products. Because the call ran on Claude Sonnet 5, the middle row applies:

```
780 input tokens × $2 per million  = $0.0016
41 output tokens × $10 per million = $0.0004
total                              = $0.0020
```

The call cost about $0.0020 at August 2026 rates. To price the same prompt on another model, read that model's own `usage` counts instead of reusing 780 and 41. Not every model uses the same tokenizer, the part that splits text into tokens. Claude Sonnet 5 and Claude Opus 5 use a newer one that produces approximately 30% more tokens for the same text, while Claude Haiku 4.5 uses the previous one.